**A browser option for Claude is missing on my work account**

*We're on a Team plan. I can use Claude in Chrome, but the built-in browser isn't offered to me at all. Who do I talk to?*

Talk to your admin. On Team and Enterprise plans, an owner controls both ways Claude can browse: the built-in browser that comes with Claude Desktop, and Claude in Chrome, the extension that lets Claude work in your own Chrome browser. Either option can therefore be missing for members of the organization.

Ask your admin to check the browser use settings for the one you can't see. The advice is identical if Claude in Chrome is the missing option.